Rafael's pull requests keep failing the style check, because he forgets to run the formatter after Claude Code edits a file. A sticky note on his monitor hasn't solved it.

Hooks in Claude Code fit this problem. A hook is a shell command that runs automatically at a defined point in Claude's lifecycle, for example before a tool runs, after an edit or on session start. Auto-formatting, linting and blocking unsafe commands are common uses.

For Rafael, the relevant point is after an edit: a hook there runs his formatter without anyone having to remember it. A hook placed before a tool runs (a tool being a capability such as running bash) serves the blocking case. To view the hook configuration for tool events, he types `/hooks`.